A managing partner at a mid-sized firm has heard colleagues mention Claude in a browser, in Word and in software built by a vendor, and she wants to know how many versions she must understand before a partners' meeting. Anthropic's guide to Claude for the legal industry names five forms. Claude Chat is the conversational app at Claude.ai for drafting, research and analysis. Claude Cowork is a desktop application for multi-step matters across files and connected apps. Claude for Microsoft 365 handles drafting, redlining and comparison in place across that suite. Claude Platform is Anthropic's API for building custom applications. Claude Managed Agents has Anthropic run a team's custom agent as a hosted service. The guide lists all legal staff as primary users of the first three, while the last two mainly serve technical users such as legal engineering and platform teams.